Donations reach the animal shelter where Esteban serves as development director through an email appeal, a spring gala, mailed letters, and social media drives. Each effort has its own report, and he has never compared them side by side. The board now wants to know where limited staff time and money should go.

Claude can do that comparison. It can analyze fundraising performance across email, events, direct mail, social media, and other channels to identify the highest-return investments. It can also help optimize resource allocation for maximum fundraising impact, which addresses the board's question. Esteban brings each channel's results to Claude, asks which investments return the most, and asks how resources should be distributed. Claude Academy presents this task under the name "Analyze fundraising performance."